The size of an artifact's content is available from the Claude Compliance API as part of the artifact version's metadata, without the content body itself. That metadata comes from `GET /v1/compliance/apps/artifacts/{artifact_version_id}` as an `ArtifactRetrieveResponse` object. The measurement is a count of bytes in the UTF-8 encoded content, given as a number, and it appears in the field called `size_bytes`.